**Autonomy and Its Limits in Claude Code's Auto Mode**

Auto mode is a permission mode in which Claude Code sends each tool call to a classifier rather than prompting the user. When the classifier blocks an action, Anthropic says, Claude Code falls back to manual approvals after three blocks in a row or twenty across a session. Anthropic also describes the mode as allowing longer stretches of autonomous work.

Nuro illustrates that longer-running use. Anthropic's article of August 7, 2026 reported that the company was running auto mode throughout its research and engineering orgs. There it powered research agents that worked overnight to hill-climb evaluation metrics, with finished pull requests (PRs) returned for review by morning.

The same article announced that auto mode would become the default on Pro, Max, Ultra, and Team plans, and what a user experienced depended on earlier choices. Someone who had never set a default permission mode would be told through an in-product notice, and new sessions would open in auto mode automatically. A person with a different default already in place might instead be asked once whether to change it to auto mode.

Organizations keep two controls. With `defaultMode` in managed settings, an admin pins the default permission mode for the whole organization. With `disableAutoMode`, the admin switches auto mode off entirely.

Anthropic attaches a caveat to all of this. Its belief is that auto mode reduces risk for most users, yet because the mode depends on classification systems, some risk remains. Where a change to production infrastructure is high-stakes, Anthropic continues to recommend that people review Claude's actions themselves.